**Q: We run Claude Code with OpenTelemetry tracing on. A colleague told me that means Code Mode is unavailable to us. Correct?**

That information is out of date if you are on Claude Code 2.1.333 or later. Version 2.1.333, released November 30, 2026, changed Code Mode to be available in sessions that have OpenTelemetry tracing turned on, so you don't have to give up tracing to use it.

The release also changed what the traces contain. In Code Mode, code makes tool calls, and each tool call made by that code got its own spans. To confirm which version a machine has, run `claude --version`.